Wei Ling runs the internal APIs for a university department. Her OAuth server gives Claude broader rights in the admissions Slack channel than in the student-help channel, and she wants to be sure a token issued for one can't turn up in the other. She also sees two token requests from admissions within a single token's lifetime.

Both points follow from how a Claude Tag authorization server connection caches tokens. Claude exchanges a short-lived identity token for her server's access token, and the cache holding those access tokens is per channel. One channel's token is never used for another, so her per-channel rights hold.

The repeat request is expected too. Even with caching, her server may see more than one grant per channel within a token's lifetime, so it shouldn't treat a second grant as a fault.